A technical writer is polishing the blurbs that describe each plugin in her team's marketplace file. One blurb is the single word "Linter", and another was pasted in with a space at the end. She wants to know the limits before she edits the rest.

The `validate-plugins` GitHub action in `anthropics/claude-plugins-community` sets them in invariant I3, one of its numbered policy rules for Claude plugin marketplaces. I3 requires a plugin's `description` to be 10–2000 characters long, with no leading or trailing whitespace. "Linter" has six characters and falls short, and the trailing space breaks the whitespace rule.

By default I3 is reported as a warning, because the `warn-invariants` input defaults to `"I1 I3 I5 I8"`. Setting `fail-on-warnings` to `true` treats warnings as failures.